Reliable paging through the Activity Feed of the Claude Platform Compliance API means taking `first_id` or `last_id` from the page just received and ending once `has_more` is `false`. A value in `after_id` or `before_id` that the API did not issue as a cursor, and that is not a well-formed activity ID either, is refused with HTTP 400 and type `invalid_request_error`. The message repeats the offending value, as it does here for `activity_invalid123`:

```text
Invalid activity_id format: 'activity_invalid123'
```